Healthy containers and quiet logs are all that a developer at a used-textbook exchange has as evidence after fixing a mistyped address. The ticket asks how the repair to the Claude Enterprise MCP tunnel was verified.

Verify it by testing the tunnel with a tool call. The setup component can't check the domain, so its success doesn't prove the value is right. The test comes after deploying the corrected domain or ID, following only the path for the install's server certificate:

- **Your own certificate** (always the case with `kubectl apply`): check it, renew it if a check fails, correct added hosts, and apply the change. Setup doesn't run.
- **One that setup issues:** remove the stored domain and run setup, unless only an added Docker Compose host is wrong.

Research preview tunnels need release 3.0.0 or later.